**Comparison: three routes to a Claude model's live metadata**

A developer who needs current facts about a Claude model can reach the Models API from Python, from TypeScript or over plain HTTP. Any of these routes is a better basis for a live answer than a static model table, which is only a cached copy.

| | Python SDK | TypeScript SDK | Raw HTTP |
|---|---|---|---|
| Fetch one model | `client.models.retrieve("<model-id>")` | Same method name | `https://api.anthropic.com/v1/models/` plus the model ID |
| Best suited to | Python services and scripts | TypeScript applications | A quick terminal check |

**From an SDK.** Besides `retrieve`, both SDKs offer `client.models.list()`, which returns all models. Its page object auto-paginates when iterated in either language. Python code loops over it directly and leaves `.data` alone:

```python
for m in client.models.list():
    print(m.id, m.max_input_tokens, m.max_tokens)
```

**Over HTTP.** The request needs two headers: `x-api-key` with the API key, and `anthropic-version: 2026-10-21`. This command fetches the record for Claude Opus 4.8:

```bash
curl https://api.anthropic.com/v1/models/claude-opus-4-8 \
  -H "anthropic-version: 2026-10-21" \
  -H "x-api-key: $ANTHROPIC_API_KEY"
```

**What carries over.** The names `id`, `display_name`, `max_input_tokens`, `max_tokens` and `capabilities` appear as JSON keys in the HTTP response and as attributes in Python. The two token fields are easy to swap by mistake: `max_input_tokens` is the context window, and `max_tokens` caps the output. For Claude Opus 4.8 they are `1000000` and `128000` respectively.